**Making suggested AI policy text fit the document and its readers**

New policy text has to sound like the document it joins, be understood by the people it concerns, and have a defined place. Matching voice and style depends on reading the real policy. A disclosure should be something the employee or customer affected can read, since legal accuracy alone is not enough. The target section is always stated, and a missing section is proposed together with a drafted header. Claude follows these drafting rules when running `policy-monitor`, a skill of the `ai-governance-legal` plugin in anthropics/claude-for-legal.